**Why the main agent didn't see each answer**

Watching a job that tags a stock-photo library, a developer expected the main agent to comment on every helper's output as it came in. It never did, and he suspected lost messages.

Nothing was lost. The job is a workflow run in Claude Managed Agents (beta, header `managed-agents-2026-04-01`), the execution of a program that the agent wrote to run many agents. In a run, each agent's result goes to the workflow program, not to the agent that the session runs. The program determines which agents run next and writes their prompts, taking the next step by itself. When the run ends, the session's agent gets a turn to read what the run did, although in some cases that turn comes later or doesn't come.